**How does the session match my reply to the right call?**

*New to Claude Managed Agents. If the agent invokes my custom tool twice, should my TypeScript code generate a correlation ID?*

The ID already exists. Each `agent.custom_tool_use` event has an `id`, a session event ID that looks like `sevt_abc123`, and you copy it into your replies. The field that holds it depends on the reply type:

```typescript
// approval decision
{ type: "user.tool_confirmation", tool_use_id: event.id, result: "allow" }

// tool output
{
  type: "user.custom_tool_result",
  custom_tool_use_id: event.id,
  content: [{ type: "text", text: "All 42 tests passed." }]
}
```

A confirmation uses `tool_use_id`, and a result uses `custom_tool_use_id`. For an approved `"ask"` call you send both events through `client.beta.sessions.events.send`, with the same `event.id` in each.